**Cutting token cost on simple file tasks**

Reading files and listing directories call for little reasoning, so a Claude Agent SDK agent limited to such work can run more cheaply. Lowering its reasoning level reduces both the tokens it uses and what it costs. The setting that does this is `effort`, with the value `"low"`. It works only on models that support the effort parameter, and a subagent's `AgentDefinition` can carry its own `effort` value that overrides the session level.